**Where are web searches and connector file transfers in the user activity data? I dug through `chat_metrics` and found nothing.**

They sit one level up, directly on the row. In the response from the Claude API's List User Activity endpoint (`GET /v1/organizations/analytics/users`, which needs a Claude Enterprise plan and a `read:analytics` API key), each entry of `data` has five top-level counts outside the per-product objects. This trimmed row shows them:

```json
{
  "claude_apps_tagged_request_count": 0,
  "connector_file_download_count": 0,
  "connector_file_upload_count": 0,
  "distinct_user_count": 0,
  "web_search_count": 0
}
```

Read `web_search_count` for searches, and `connector_file_download_count` or `connector_file_upload_count` for connector files. In code, that means a path such as `data[0].web_search_count`, with no product object in between.